**Is enterprise-managed authorization for Claude connectors still in beta?**

No. Anthropic announced in the Claude changelog that enterprise-managed authorization for connectors has left beta and is generally available. The feature provides central authorization for MCP connectors, the connections that link Claude to outside services such as Slack or Figma. Central means that admins provision those connectors through the organization's identity provider, the system that handles sign-in. The changelog entry is titled "Enterprise-managed authorization for connectors is now generally available," and it lists Team and Enterprise as the account types that the feature applies to.